**Q: I memorized "memory stores always use `agent-memory-2026-07-22`". Someone in our channel says that isn't universal. Who's right?**

Your colleague is right. The beta header for memory store endpoints depends on the platform that you call:

| Platform | Beta header for memory store endpoints |
| --- | --- |
| Claude API | `agent-memory-2026-07-22` |
| Claude Managed Agents for Amazon Bedrock | `managed-agents-2026-04-01` |

Your rule holds on the Claude API, where `/v1/memory_stores` and its sub-resources need `agent-memory-2026-07-22` on every request, and adding `managed-agents-2026-04-01` alongside it returns a `400` error. Claude Managed Agents for Amazon Bedrock is the exception: its memory store endpoints take `managed-agents-2026-04-01` rather than the memory-specific value. Code that targets both platforms has to choose the value by platform.